For a trade-show demo, a sheet-music publisher's developer wrote a handler that instantly approved anything the agent paused on. The demo shipped, the handler stayed, and the configuration still says that unpublishing a score needs approval.

In Claude Managed Agents (beta), a tool's permission policy can pause a call: `always_ask` holds every call for your approval, and `auto` may pause one after the server evaluates it. The pause protects you only if someone looks. A client that allows every paused call without showing it to a person is the same as `always_allow`, the policy under which calls run with no approval at all.

The publisher should replace the handler with one that shows each paused call to an editor, waits for the review, and allows the call only afterward. The `always_ask` setting on the unpublishing tool stays as it is.